**Q: I'm starting a Zoom Video SDK project on Linux and saw that it needs Qt5. I assume I just install Qt5 system-wide with my distro's package manager first?**

No. The Qt5 dependencies troubleshooting guide in the Zoom plugin's video-sdk skill, a partner-built plugin in Anthropic's knowledge-work-plugins GitHub repository, marks this point as critical: the Zoom SDK requires the specific Qt5 libraries bundled with the SDK, and system Qt5 should not be installed. The guide's instruction reads "Do NOT install system Qt5." The bundled copies come in the SDK samples, under `samples/qt_libs/Qt/lib/`, and those are the ones to use. The same guide names a conflict between system Qt5 and the SDK's Qt5 as the cause of the error "version `Qt_5.15' not found".